**What does Candid get when I search through Claude?**

*Does enabling the Candid connector send my personal details to Candid? And what happens to my queries?*

No personal user data is shared with Candid. The search queries that go through the Candid connector are used only to retrieve relevant results. If you ask Claude for foundations in California that fund youth education programs, for instance, the query serves to fetch the matching foundations.

The data flowing back to you is also limited in scope: the connector accesses publicly available nonprofit information only. The Candid connector, which links Claude to data on 1.9M+ nonprofits and foundations, is in beta and available on paid Claude plans. Candid-specific questions can be emailed to partnerships@candid.org.